**Canceling or deleting a message batch from TypeScript**

Canceling a message batch uses the POST verb on a `/cancel` sub-path of the batch's URL, and the answer is typed `MessageBatch`. Deleting one uses the DELETE verb on the batch's own URL, and the answer is typed `DeletedMessageBatch`. With Anthropic's TypeScript SDK, the first job belongs to `client.messages.batches.cancel` and the second to `client.messages.batches.delete`.

```ts
// POST /v1/messages/batches/{message_batch_id}/cancel
client.messages.batches.cancel(messageBatchID, { ...params })
// DELETE /v1/messages/batches/{message_batch_id}
client.messages.batches.delete(messageBatchID, { ...params })
```